**Where is the reason in a thread's 404 response?**

*New to this. A follow-up request on my Claude message thread came back 404. Which field tells me what went wrong, so I can log it?*

Read `error.details.error_code`. When the Claude API can't continue a message thread (beta, header `message-threads-2026-08-12`), the continue request returns a 404 error with that field set to `thread_not_found`. The code tells you only that the thread can't be continued; the response does not say which cause applied.

Check the code before acting on the status. A request that names a model that does not exist also returns a 404, and resending the conversation is no answer to that. The replay, which sends the full conversation with `system` and `tools` in a new create request, is the recovery for `thread_not_found`.